An online bookshop lets a Claude Managed Agents agent clean up catalog records. To stop runaway costs, the developer wrote a watchdog that counts tokens and kills jobs, losing their progress.

A session budget handles this on the platform. Added on August 7, 2026, it is a hard cap on a session's spend, priced at public list rates. The amount is given in cents, so "500" is $5, and a $20 cap is "2000".

When a session reaches its budget, it pauses with the `budget_reached` stop reason instead of starting new model requests. Changing or removing the budget resumes it, so the developer can review a paused cleanup job and raise the cap. Deployments accept the same budget and apply it to each session they start.